**A hobby server at home and a work server behind the VPN**

Grace has two MCP servers. One runs on a spare computer in her apartment under a free hostname that follows her changing home address. The other lives at work, under a name that loads once she is on the company VPN. Both fail on claude.ai with "Couldn't reach the MCP server."

Both setups commonly produce addresses that claude.ai connectors refuse. A dynamic DNS hostname often resolves to a home network behind NAT or carrier-grade NAT. An internal corporate DNS name resolves on the VPN but does not resolve to a routable address from the public internet. Since connectors run on Anthropic's infrastructure and reach servers over the public internet, Claude rejects a non-routable address before sending any HTTP request.

Each server needs a publicly routable endpoint: a cloud host with a public IP, a public reverse proxy, or a tunnel.